Joining or starting a Zoom meeting or webinar, with credentials suited to the user's role, is the third step in a Meeting SDK Web Component View app, not the first. SDK initialization and event handler registration come at the start, and authentication of the SDK session/token comes second. Handling of in-meeting events and network/media state updates is the fourth and last step. This ordering is the lifecycle check in the preflight runbook of the Zoom plugin from Anthropic's knowledge-work-plugins repository.